Can a single Claude Platform workspace send some calls with safeguards and others without, or exempt one model? Not under Enterprise Frontier Safeguards (EFS), the beta feature that applies to every request to every model wherever it is enabled. Partial coverage comes from dividing the traffic: one workspace has EFS on, and another has it off. The workspace with EFS has to be one other than the Default Workspace, which is unable to use the feature.